"I want something that helps with our data pipelines," Wen tells a colleague, and then realizes she can't say much more than that. She plans to have Claude generate an agent for her Claude Code plugin, and she needs a description to send.

Step 1 of the AI-Assisted Agent Generation Template, part of the agent-development skill in Anthropic's plugin-dev plugin, is called "Describe Your Agent Need". It gives the author four questions to think about:

- What task should the agent handle?
- When should it be triggered?
- Should it be proactive or reactive?
- What are the key responsibilities?

Wen's answers become the agent requirements that fill the description slot in the next step's prompt. The template's sample request shows the result in two sentences: an agent that reviews code changes for quality issues, security vulnerabilities and adherence to best practices, called after code is written, providing specific feedback.